Staging and production for a furniture maker's quoting agent run different releases of the same agent server. The developer keeps one wiki page of operating notes and can no longer tell which lines apply to which machine.

For self-hosted Claude Managed Agents, the reference he needs arrives with the software. Every release ships as an archive, and each archive includes `operator-guide.md`, an operator guide written for that version. Because you install each release yourself when you host the service, two deployments can sit on different versions. He should take the guide from the archive that staging was installed from when he works on staging, and the guide from production's archive when he works on production. Claude can use the file too: have Claude read it to get help with configuring and running the server. The download itself is available on request through your Anthropic account team.